Last week Ingrid's team at a retail analytics firm archived a service account from a finished project. Today she wants a record of which workspaces it had been in, so she asks the API, and the list is empty with no error to explain why.

The empty result follows from how List Workspaces For Service Account works. This beta Claude API endpoint, `GET /v1/organizations/service_accounts/{service_account_id}/workspaces`, returns memberships only while the service account is active. For an archived account, a request without a `page` cursor returns an empty list. A request that does carry a cursor gets a 400 invalid-request error instead, because archiving stops the cursor from matching. If Ingrid wants such a record for the next account, she should call the endpoint before archiving, using an OAuth access token with the `org:admin` scope rather than an Admin API key.